**Q: What do 4004 through 4007 mean in the Zoom Meeting SDK for Web, and who can resolve each one?**

All four are connection errors in the 4000-4999 range, according to the error-code reference in the Zoom plugin for Claude, which is part of Anthropic's knowledge-work-plugins repository.

- `4004` MEETING_ENDED: the meeting has ended, and an ended meeting cannot be joined.
- `4005` MEETING_CAPACITY_REACHED: the meeting is full, and the host needs to increase capacity.
- `4006` MEETING_LOCKED: the meeting is locked, and the host must unlock it to allow joins.
- `4007` REJECT_BARRIERS: the join was rejected by information barriers, so contact the admin about policies.

The host resolves `4005` and `4006`, while `4007` goes to the admin.